**Repository skill discovery in Claude Managed Agents**

Repository skill discovery runs when a Claude Managed Agents session (beta `managed-agents-2026-04-01`) mounts a GitHub repository. At session start, the harness that runs the agent scans `.claude/skills/` at the repository root. For every skill it finds, it adds three things to the agent's system prompt: the skill's name, its description and its path inside the sandbox. A skill is a directory containing a `SKILL.md` file of instructions. Discovery happens only on Anthropic-hosted environments of type `anthropic_cloud`. Self-hosted sandboxes don't clone GitHub repositories, so they get no repository skills.